A quoting manager without Fusion connected does not want anyone typing in a feature list for a line, and asks whether the quote can move on without one. The Claude for Manufacturing plugin's rfq-to-quote skill gives a second option besides the hand-entered list: skip step 7, the design step that would otherwise build an internal estimating model of the part. No geometry estimate is produced for that line. The hours ladder, the ranked set of bases for estimating hours, starts at whatever rung exists. That means recorded actuals when the plant has them and first principles otherwise, and the basis is labelled as such. Skipping step 7 does not skip the review: the line still stops at Gate 3, where the estimator confirms or corrects what the line's hours will rest on.